**Finding the right contact tool in the ActiveCampaign connector: a guide by need**

The ActiveCampaign connector is listed in the Claude marketplace (claude.com/marketplace/plugins/activecampaign-connector) and is added to Claude to create and send campaigns, build automations, automate reporting, and analyze performance. Many of the tool names in its listing concern contacts. The listing shows names only, so this guide sorts them by what each name indicates.

**If the need is to read contact records,** the candidates are `list_contacts` for many and `get_contact` for one.

**If a record must be written,** two names apply: `create_or_update_contact` and `update_contact`.

**When contacts arrive in bulk,** `bulk_import_contacts` is the import tool, and `bulk_import_status_list` is its companion.

**For ranking, scores, or activity,** the tools are `get_top_contacts`, `get_contact_score_values`, and `list_contact_activities`.

**Where custom fields are involved,** the connector has `list_contact_custom_fields` and `get_contact_custom_field`.

**If the task concerns lists,** six tools are named. Reading is matched by `list_lists`, `get_list`, and `get_contact_list_memberships`. Changing is matched by `create_list`, `update_list`, and `add_contact_to_list`.

**Two further tools** stand apart from these groups: `get_profile` and `is_phone_only_contacts_enabled`.

The word "list" plays two roles in these names. At the start, as in `list_contacts`, it is a verb. In `create_list` or `add_contact_to_list` it is the object. The tool `list_lists` uses it both ways.